Spending on risk detection, the session review feature of self-hosted Claude Managed Agents, comes from billed calls to Claude Haiku 5.5. A team that runs many agents and wants to rein in that spend can reduce how many of them are under review. The change belongs to an administrator, and the control is the choice of agents: the administrator can select fewer agents to review.